Two things from the Activity Feed are needed to verify an Access Transparency event against the beta transparency log. One is the bytes of the event as you fetched them, which the proof is checked against. The other is the event's leaf index, its position in the log, delivered as `transparency_log_leaf_index`. Since the index always comes with the event, the activity ID plays no part in the request, and `GET /v1/compliance/transparency_log/inclusion` has no way to search by it.